Before launch, the solo founder of a subscription app looks over her login flow and checkout code and worries about holes she can't see. The claude-automation-recommender skill, part of Anthropic's claude-code-setup plugin, recommends a security-reviewer subagent, a specialized Claude instance for security-focused code review, when it detects any of these:

- auth code: `auth/`, `login`, `session` patterns
- payment processing: `stripe`, `payment`, `billing` patterns
- user data handling: `user`, `profile`, `pii` patterns
- API keys in code: environment variable patterns

Her login and checkout code match the first two. The template is meant to catch OWASP vulnerabilities, auth issues and data exposure. It runs on sonnet with Read, Grep and Glob, a tool set the template keeps read-only for safety, so Write and Bash are not included.